The preflight step of `/create-docker-mcp-tunnel`, a command in the mcp-tunnels plugin, checks the required tools and has Claude report what is missing before going further:

```bash
docker --version && docker compose version && openssl version
```

Docker and Docker Compose are required, and so is OpenSSL 1.1.1+, because the certificate commands use `-addext`, which is available from 1.1.1. If `docker compose` (v2) is unavailable but `docker-compose` (v1) exists, the command instructs Claude to use v1 and tell the user.